Risk Assessment and Assumption Analysis is Skill 2 of the scientific-problem-selection skill, which belongs to the Bio-Research plugin in Anthropic's knowledge-work-plugins GitHub repository. Its job is to help scientists identify, quantify and manage the risk in a research project systematically, and its method is rigorous analysis of the assumptions the project rests on. It is not a starting point on its own: it builds directly on the Problem Ideation Document that Skill 1 produces.